Each SDK language needs a way to keep servicing work items after a webhook handler has replied, when the handler wakes a self-hosted Claude Managed Agents worker. Go code starts a goroutine whose context derives from `context.Background()`. TypeScript code leaves a promise detached from the request instead of awaiting it. Python code schedules the coroutine and, where the framework might garbage-collect an unreferenced task, saves a reference to it. The Python call that does the scheduling is `asyncio.create_task(drain())`, where `drain()` is your coroutine that empties the work queue.